# How to write a variance narrative with the finance plugin's variance-analysis skill

The variance-analysis skill belongs to the finance plugin in Anthropic's knowledge-work-plugins repository on GitHub. A variance narrative is the short written explanation that accompanies a gap between an actual figure and its comparison, such as a budget. The skill does not provide financial advice, and qualified financial professionals should review every analysis before it is used in reporting.

**Step 1. Fill in the template.** The skill gives Claude this structure:

```
[Line Item]: [Favorable/Unfavorable] variance of $[amount] ([percentage]%)
vs [comparison basis] for [period]

Driver: [Primary driver description]
[2-3 sentences explaining the business reason for the variance, with specific
quantification of contributing factors]

Outlook: [One-time / Expected to continue / Improving / Deteriorating]
Action: [None required / Monitor / Investigate further / Update forecast]
```

**Step 2. Test the draft against six qualities.** A good narrative is specific, naming the real driver rather than saying "higher than expected". It is quantified, with the dollar and percentage impact of each driver, and causal, explaining why the variance happened and not only what happened. It is forward-looking about whether the variance will continue, actionable about any follow-up or decision, and concise at 2-4 sentences.

**Step 3. Remove the anti-patterns.** "Revenue was higher than budget due to higher revenue" is circular, and "Expenses were elevated this period" is vague because it names neither the expenses nor the cause. The word "Timing" needs a statement of what was early or late and when it will normalize, and "One-time" needs a description of the item. A material variance cannot be put down to "Various small items"; it must be decomposed further. Offsetting items deserve mention alongside the largest driver.